`this server runs no workflows` is text in the `400` error that confirms dynamic workflows (beta) are off on a self-hosted Claude Managed Agents server. To trigger it as a check, attempt to create an agent using the following multiagent configuration:

```json
{ "type": "multiagent_20261001", "workflows": { "type": "enabled" } }
```

A server with the feature turned off rejects the request with that error.